**Q: We have foreign subsidiaries where a local firm handles the filings. I assume the entity-compliance report calculates their due dates like any other entity?**

It doesn't. In the report produced by the entity-compliance skill of the corporate-legal plugin (anthropics/claude-for-legal), international entities flagged `agent_managed: true` appear in their own agent-managed section, listed by country. Each line names the local agent and tells you to confirm status directly with that agent, in place of a calculated due date. Entities with no local agent on record are flagged so you can add one with `--update`. The template lines are:

```
🌐 AGENT-MANAGED ([N]):
  [Entity] / [Country] / [Filing type] — managed by [local agent]; confirm status directly
  [Entity] / [Country] — no local agent recorded; add one with --update
```